**Q: Is there a cap on how often my skill can call agent mocks during `claude plugin eval`? And do replayed answers get a free pass?**

There is a cap, and replays count toward it. Eval runs in Claude Code use mocks in place of a plugin's real MCP servers by default, and every `type: agent` mock in a run draws on one shared call budget rather than having its own.

The budget is four times the case's `max_turns`, which comes to 40 calls at the default of 10 turns. Calls answered from `.replay/` recordings use up the same budget. To see the figure for a given case, read its `mock budget` progress line. A call past the budget aborts the run with score 0.